**What's a stable ID for a dropped thinking block on the Claude API? Our agent compacts its history as it goes.**

Use the block's own content. On preserved-thinking models such as Claude Mythos 5.1, `drop_block` mode reports dropped blocks as `input_transformations` entries, each with a `path`. Resolve that `path` against the request body you sent, then key the block by its `signature`, or by its `data` if it is a `redacted_thinking` block. In Python:

```python
def block_key(block):
    if block["type"] == "redacted_thinking":
        return block["data"]
    return block["signature"]
```

The `path` itself is a poor key. Truncating or compacting history shifts paths, so the same block would be counted again at its new index.